Once you have settled what a better benchmark result would change in your work, the rule needs to be stored for the next model release, when you will rerun the benchmark. It goes into your benchmark skill. Staying in the chat where you refined it, send Claude the message "Add the final rule to my benchmark skill." This is the closing step of lesson 39 in Claude Academy's AI Fluency for Scientists, a beta course.